Enterprise Frontier Safeguards (EFS), in beta on Claude Models on Google Cloud (Anthropic managed), carries no charge from Anthropic. Costs come from your cloud provider, which bills for storage, reads, writes and key operations, plus any network transfer that applies. Anthropic reads from and writes to your bucket from its own regions, and that can change what you pay for network transfer.